**Code review: search handlers for a Claude Managed Agents custom tool**

A teammate submitted two Python pipelines for host-side custom tools, meaning tools that your own process runs with pymongo when the managed agent calls them.

```python
vector = [{"$vectorSearch": {"index": vector_index, "path": "embedding",
                             "queryVector": qvec, "numCandidates": limit, "limit": limit}}]
lexical = [{"$search": {"index": search_index,
                        "text": {"query": query, "path": LEXICAL_PATHS}}}]
```

These comments compare them with the builders in the MongoDB Atlas recipe of the Claude Cookbook (June 22, 2026).

**1. Candidate count.** `build_vector_pipeline` sets `numCandidates` to `candidates or max(50, limit * 10)`, so without an explicit value it never drops below 50.

**2. Missing filter.** The recipe's vector stage filters on `status`, and `status_in` defaults to `DECIDED_STATUSES`, so a pending case is matched against decided ones.

**3. No cap on text results.** `build_lexical_pipeline` follows `$search` with `{"$limit": limit}`.

**4. No projection.** Both builders end with `_project_stage()`, a `$project` stage that includes the configured `PROJECT_FIELDS` and sets `_id` to 0. A raw MongoDB ObjectId is not JSON-serializable, which matters when the result goes back through `json.dumps`. The hybrid builder uses the same stage and adds `score` as `{"$meta": "score"}`; these two do not.

Revised version:

```python
project = {"$project": {**{f: 1 for f in PROJECT_FIELDS}, "_id": 0}}

vector = [
    {"$vectorSearch": {
        "index": vector_index,
        "path": "embedding",
        "queryVector": qvec,
        "numCandidates": candidates or max(50, limit * 10),
        "limit": limit,
        "filter": {"status": {"$in": list(status_in)}},
    }},
    project,
]
lexical = [
    {"$search": {"index": search_index, "text": {"query": query, "path": LEXICAL_PATHS}}},
    {"$limit": limit},
    project,
]
```